A synthetic biologist at a small startup fears that larger labs are already chasing his idea, and he wants a compact picture of where he stands. The Literature Context part of the Problem Ideation Document supplies one. That document is the deliverable of the Intuition Pumps skill in Anthropic's bio-research plugin, and Literature Context sits on its second page, Critical Analysis. It holds three things: 3-5 key papers that inform or relate to the work, the degree of competition rated low, medium or high, and the user's edge or advantage. Earlier in the workflow, the skill directs Claude to use PubMed to determine the degree of competition, identify relevant methodological advances and find analogous approaches in other fields.